**Why Anthropic's 2026 discernment findings don't describe all AI users**

A group of motivated people who opted into getting better at working with AI likely has practices above the general-population baseline. That was the sample when Anthropic asked Claude Academy registrants how they verify Claude's output: 129 started an interview, 94 finished, and the group leaned experienced and technical. Everything collected was self-report. The results therefore list what this group does and do not measure how common those habits are elsewhere. They appeared on 2026-09-10 as the Anthropic Education Report "How people check Claude's work."